**Q: Claude Academy says I haven't been added to my organization yet. Which Academy setting fixes that?**

None of them. That message means your Claude account isn't yet attached to your organization's Academy access, and it isn't something you can change from inside Claude Academy.

The fix starts with your organization's Claude admin, who has to add you. Once the admin has done that, sign out of claude.ai, sign back in, and re-authorize Academy by signing in to it again.